**If I ask the claude-for-legal written-consent skill for a consent approving a new debt facility, I get a warning but can still have a draft, right?**

Right. A new debt facility is in the skill's review-flag category for major one-off actions, so Claude is told to show a notice headed "Outside counsel review recommended" before drafting. It names the action type and says this is a major corporate action where a precedent-adapted draft may not be sufficient. It suggests having outside counsel review before circulation and ends: "Want me to proceed with a draft anyway?" A stricter gate applies if you also ask for same-day signature. Then the skill halts until you choose drafting followed by outside counsel review, or name outside counsel who already cleared the draft path.